**Porting note: moving an agent's file handling from Python to Go, Java or Rust**

Suppose a Python service runs Managed Agents sessions and uses the Claude Files API on both ends. Uploaded files reach the agent either as session resources, mounted read-only in the session's sandbox under `/mnt/session/uploads`, or by `file_id` inside an `image` or `document` block of a `user.message` event. Whatever the agent writes to `/mnt/session/outputs/` comes back through a Files API download. None of that depends on the language; the SDK spelling does.

*Namespaces.* Python's stable `client.files` and beta `client.beta.files` (names shared by TypeScript and Ruby) become `client.Files` and `client.Beta.Files` in Go and C#. Java and Rust use method calls: `client.files()` and `client.beta().files()`. PHP writes `$client->files` and `$client->beta->files`, with its beta classes in `Anthropic\Beta`. The stable namespace covers ordinary file operations, while the beta one is for Files features still in beta.

*Passing a beta.* Listing only one session's files uses `scope_id`, which works under a Managed Agents beta header, so that call belongs in the beta namespace. Python, TypeScript, PHP and Ruby accept the beta name in `betas`. Go and C# capitalize it as `Betas`, Java calls `.addBeta()`, and Rust calls `.add_beta()`.

*Pagination.* The old service may page with `after_id`. On `GET /v1/files`, a request with `anthropic-beta: managed-agents-2026-04-01` and without `files-api-2025-04-14` tolerates `before_id` and `after_id`, provided neither is mixed with `page` or `ids[]`, and returns `has_more`, `first_id` and `last_id` beside `next_page`. Later Managed Agents beta versions get the plain shape with no such allowance, so write the port around `page` and `next_page`.